**From a small live view to the full tool in Claude**

Someone who wants to see an entire connected tool without leaving Claude has two placements to choose from, next to the chat or filling the screen. Previously the tool showed up as a small live view. The feature that makes the larger view possible is Claude's interactive connectors, as announced in Anthropic's Claude changelog. Whether a given tool opens this way depends on its connector supporting the option.